**Decision guide: processor payouts in a Xero close**

Xero customers commonly receive Square, Stripe and PayPal payouts through a bank feed. A payout is then already in the ledger as a bank line, and the open question is whether that line has been matched. Step 3 of the month-end-prep skill, in Anthropic's Small Business plugin, sorts payouts as follows.

**Is there an unreconciled bank line that names a processor?** Claude searches the payee and reference of unreconciled transactions for Square, Stripe, PayPal or Shopify Payments and lists the results per processor as action items, for example: "Stripe: 4 payouts, AUD 3,180, unreconciled."

**Is the processor line already reconciled?** It is matched net-to-net to the processor's settlement report in order to verify fees.

**Does the processor lack a bank feed, or does the owner want fees checked?** The settlement CSV path is kept for those cases.

**Is there no bank line at all?** This happens when the feed is not set up or the bank is manual. The payout falls back to the CSV match described in paypal-settlements.md.

Unreconciled lines matter beyond payouts, since they are Xero's "needs attention" signal. Xero requires an account code when a bank line is reconciled, so QuickBooks categories like "Uncategorized Expense" and "Ask My Accountant" do not come up. What remains is money that moved without being matched to a bill, invoice, or spend/receive transaction by month end.

Step 2 reports how many such lines exist and their amount, and lists them for the owner to reconcile in Xero before the close advances. The count also fills the "Needs attention" row of the Step 6 summary. Claude is told not to call these lines errors. They are work not yet done, and the owner may have a reason, such as a payout not yet split or a supplier bill not yet entered.